Amadou writes software for an outdoor-events company and wants Claude on Amazon Bedrock to fetch the weather for venues. He would like a model to imitate, especially for the place input, which people could write in many ways.

A well-described example is the `get_weather` tool. Its definition is a `toolSpec`, the structure that holds a tool's `name`, `description` and `inputSchema`. The multi-sentence description explains what the weather tool does, when to use it, and what data it returns: temperature, conditions and humidity. The `inputSchema`, which holds the argument specifications, has a required `location` string, and the schema gives specific examples of valid location formats such as "London,UK". Amadou follows the same pattern for his own tool: he states purpose, timing and returned data in the description, and he writes sample values for the location argument.